TwelveLabs is a plugin in the Claude plugin marketplace, where its listing carries the "Anthropic verified" label. The listing describes it as a "TwelveLabs video AI integration." It covers three operations on video: indexing, searching and analyzing. All three are carried out using TwelveLabs' multimodal AI platform, so the plugin shares its name with the provider of the platform that it connects to.